Narrowing a set of contacts to the relevant people, and putting them in a useful order, can be done in Claude by segment, by role, by lead score or by website visits. Both operations, filtering and sorting, are covered in the marketplace wording "Filter and sort contacts by segment, role, lead score, or website visits." The line describes the Common Room connector for Claude.